**Long call chains or bulky intermediate results: which feature fits**

A developer on the Claude API may find that a tool returns far more data than Claude needs, or that one job takes a long sequence of calls. Under standard tool use, each of those results enters the context window in full. Having a script make the calls and trim the data first means that only the final output reaches Claude. For both the long chain and the oversized result, the feature to choose is programmatic tool calling.